**Q: Does the Compliance API's effective settings response come from some nightly snapshot? And where would I see the person behind a change?**

Nothing is snapshotted. `GET /v1/compliance/organizations/{org_uuid}/settings` reflects the state at read time, so it is the place to get an organization's current resolved settings.

For who changed what, and when, use the Activity Feed. Changes to most of these settings surface there as events. That is most and not all, so don't count on a feed event for every setting that the endpoint returns.

If what you want is the current results of Anthropic's recommended security controls, that is a separate topic, covered under Security posture in the Compliance API.